A developer maintaining Slack automation for a consulting firm sends a `POST` that merely clears a channel setting. Since it adds nothing, the `403` is a surprise. The code is `compliance_configuration_restricted`:

```text
this organization's compliance configuration does not let Claude Tag store anything new
```

The Claude Tag API (beta, Claude Enterprise organizations only, header `anthropic-beta: experimental-claude-tag-2026-10-21`) returns this code for two causes:

- **A restricted compliance configuration, such as zero data retention.** The API refuses every `POST` request, including one that only clears a value.
- **A customer-managed encryption key.** The API can refuse some requests.

Under the first cause, shrinking or rewording the `POST` body won't get it accepted. For either cause, the developer asks the Anthropic account team what the organization can change.